A vineyard's harvest-planning plugin has a skill file at its root with a description, version, and license in its header. After an upload, the plugin's manifest shows none of them, while a colleague's similar plugin picked up all three.

The difference is a condition in the Plugins API for Claude Enterprise. A top-level `SKILL.md` adds to the manifest if its frontmatter declares plugin components under a manifest key, such as `commands` or `mcpServers`. The colleague's file does. The server then merges those keys into the manifest together with the frontmatter's `description`, `version`, and `license`.

Two limits apply to the merge: `hooks` stay with the skill, and `.claude-plugin/plugin.json` wins wherever both files set a value. Since the vineyard's file declares no components, its author writes the three values in `plugin.json`.